`confluent-skill-reviewer` is the review skill in the Streaming Skills Plugin, which appears in the Claude plugin marketplace. It examines a Confluent agent skill in its repository and measures it against four standards: the Agent Skills spec (agentskills.io), the Confluent conventions in CLAUDE.md, the PR (pull request) template gates, and the evals-as-contract rule.